**Creating, reading and changing a user profile in Go**

Changing a user profile in Anthropic's API is a POST to /v1/user_profiles/{user_profile_id}, which the Anthropic Go SDK performs with `client.Beta.UserProfiles.Update`. Reading the profile is a GET on that path, through `client.Beta.UserProfiles.Get`. Creating one is a POST to /v1/user_profiles with no ID, through `client.Beta.UserProfiles.New`. Whichever of these beta calls you make, the result is an `*anthropic.BetaUserProfile`.

```go
// newParams: anthropic.BetaUserProfileNewParams
created, err := client.Beta.UserProfiles.New(ctx, newParams)
// query: anthropic.BetaUserProfileGetParams
current, err := client.Beta.UserProfiles.Get(ctx, userProfileID, query)
// updateParams: anthropic.BetaUserProfileUpdateParams
updated, err := client.Beta.UserProfiles.Update(ctx, userProfileID, updateParams)
```